**First time as an Owner: my engineer wants a "connect token" for our MCP tunnel. What is it, and what should I watch for?**

A connect token is what a tunnel client uses to connect to your Claude Enterprise MCP tunnel. Open the tunnel's page in claude.ai, find **Connect tokens**, and click **Create connect token**. You give it a name and pick a lifetime under **Expires in**.

Three cautions apply. Any tunnel client that connects with the token can receive any request for the tunnel, so a leaked token exposes the tunnel's traffic. The value appears only once, so copy it immediately. It also expires, so write down the date and track it. Send the token to the engineer through your organization's secrets manager.